In Anthropic's "Ship Your First Managed Agent" workshop, the postmortem-report skill gives the agent no template for the postmortem PDF. The agent builds the document itself, inside its sandbox, and chooses the design. The skill sets the goal in terms of two readers: "Design it so a director understands the event in one minute and an engineer can check every claim."